**Q: I want Claude to click around a desktop from Python. Which class in the Anthropic SDK do I import to get a working driver?**

There isn't a ready-made one: the Anthropic Python SDK ships no desktop driver. It provides the beta computer toolset, `computer_toolset_20260801`, a single `tools[]` entry that gives the model a family of desktop tools such as `screenshot`, `left_click` and `type`. The SDK's identifiers call these tools *members*. You write the driver by subclassing `BetaAbstractComputerToolset20260801` and implementing the tools your backend supports. The backend is whatever reaches your desktop, for example a VNC client, a remote-desktop API or xdotool.

```py
from anthropic.tools.computer import BetaAbstractComputerToolset20260801

class MyDesktop(BetaAbstractComputerToolset20260801):
    def __init__(self, backend, **options):
        super().__init__(**options)
        self.backend = backend
```